**Reading, changing and removing one user profile in Go**

Once a Go program holds a user profile's ID, three operations are available on /v1/user_profiles/{user_profile_id} through the Anthropic Go SDK (anthropic-sdk-go). A read is a GET that yields `*anthropic.UserProfile`, made with `client.UserProfiles.Get`. A change travels as a POST, yields the same type, and belongs to `client.UserProfiles.Update`. A removal is a DELETE whose result has a different type, `*anthropic.DeletedUserProfile`, and the method for it is `client.UserProfiles.Delete`.

```go
// Signatures
client.UserProfiles.Get(ctx context.Context, userProfileID string, query anthropic.UserProfileGetParams) (*anthropic.UserProfile, error)
client.UserProfiles.Update(ctx context.Context, userProfileID string, params anthropic.UserProfileUpdateParams) (*anthropic.UserProfile, error)
client.UserProfiles.Delete(ctx context.Context, userProfileID string, body anthropic.UserProfileDeleteParams) (*anthropic.DeletedUserProfile, error)
```